A trial protocol has to say how its endpoints are measured, when and by whom. For the primary endpoint, a protocol drafted with the clinical-trial-protocol skill from Anthropic's life-sciences repository identifies the assessor (trained investigator, blinded assessor, central reader or participant self-report), ties timing to the Schedule of Activities, and explains standardization and data collection through source documents and eCRF (electronic Case Report Form) entry. It details the procedure and gives the scale's name, range, clinically meaningful difference and, if validated, its validation reference. The skill asks Claude for comparable detail on each of 2-5 secondary endpoints. This content is Section 8.1, Efficacy Assessments.